To show what an ADVISABLE update looks like, the policy-monitor skill of the privacy-legal plugin (anthropics/claude-for-legal) offers a hypothetical. The privacy policy says "we may share data with service providers." A DPA, a data processing agreement, was signed with a new analytics vendor. The policy doesn't name that vendor, but it doesn't exclude the vendor either. The skill's conclusion is that adding the vendor to a named subprocessor list is advisable, if such a list is maintained.